# Reading an `mcpServers` entry: questions and answers

*How does Claude for Desktop learn about a Model Context Protocol (MCP) server?*
It reads the `mcpServers` key in `claude_desktop_config.json`. Until one or more servers there are properly configured, the app's MCP UI elements stay hidden.

*What does an entry for a Python server run with `uv` look like on Windows?*

```json
{
  "mcpServers": {
    "weather": {
      "command": "uv",
      "args": [
        "--directory",
        "C:\\ABSOLUTE\\PATH\\TO\\PARENT\\FOLDER\\weather",
        "run",
        "weather.py"
      ]
    }
  }
}
```

*What do the parts mean?*
The key `weather` is the server's name. The `command` and `args` values together form the launch command. With the macOS and Linux path, that command is `uv --directory /ABSOLUTE/PATH/TO/PARENT/FOLDER/weather run weather.py`.

*How does that compare with starting the server by hand?*
From a terminal, the MCP tutorial's weather server starts with `uv run weather.py` and then listens for messages from MCP hosts. The configured command runs the same script and adds `--directory` with the project folder.

*Where does the directory value come from?*
It must be an absolute path. In Windows Command Prompt, `cd` shows it, and on macOS or Linux `pwd` does. A Windows path in JSON needs each backslash doubled, as above, or forward slashes instead.

*Is the bare name `uv` always sufficient as the command?*
Not always. You may have to give the executable's full path in `command`. To find it, use `where.exe uv` on Windows or `which uv` on macOS and Linux.